**Q: My Claude Code plugin command can't seem to find its scripts or config. How do I see what's going on?**

The command-development skill in the plugin-dev plugin (anthropics/claude-plugins-official) suggests adding debug lines to the command. First, verify that `${CLAUDE_PLUGIN_ROOT}`, the environment variable for the plugin's root, expands:

```markdown
!`echo "Plugin root: ${CLAUDE_PLUGIN_ROOT}"`
```

Next, list the plugin's directories to check that its resources exist:

```markdown
!`ls -la ${CLAUDE_PLUGIN_ROOT}/scripts/`
!`ls -la ${CLAUDE_PLUGIN_ROOT}/config/`
```

All three lines use the bash-execution syntax, an exclamation mark followed by a shell command in backticks. The `echo` line shows the value that the variable took, and the two `ls -la` lines show what the `scripts` and `config` directories contain.